**`server.resources.limits.memory` and the 6 GiB requirement**

`server.resources.limits.memory` matters on Kubernetes clusters where a quota or policy caps memory. Setting it to `4Gi` keeps the old limits on memory and session size for self-hosted Claude Managed Agents 0.20.0. The other choice is to allow 6 GiB for each server. A capped cluster that does neither ends up with a server that doesn't start. As a chart value, the setting goes outside `server.config` in the server values file.